**I've built Zoom integrations before, but never with Virtual Agent. Where do I actually get the app credentials and the campaign settings that the Zoom plugin's virtual-agent skill expects?**

They come from two different places, according to the environment-variables reference in the virtual-agent skill of the partner-built Zoom plugin (Anthropic's knowledge-work-plugins repository). Zoom Marketplace app credentials come from the OAuth app in Marketplace. Virtual Agent campaign and entry settings are in the Zoom admin portal, in its AI Management area.

AI Management also covers a third item that the reference lists: the knowledge base ID, which appears in the Knowledge Base settings there and goes into `ZVA_KB_ID` for custom API sync.